**Q: A teammate archived an agent and a memory store in Claude Managed Agents while some sessions were still going. What breaks?**

Sessions that already exist keep running. The catch is the memory store: archiving blocks writes to it, so anything those sessions write no longer reaches the archived store.

New sessions are affected more directly. They can't reference an archived agent, environment or memory store, so any code that starts sessions with the archived agent's ID or attaches that store can no longer do so.

Archiving can't be undone, since Managed Agents has no unarchive. Future sessions have to point at an agent, environment and memory store that haven't been archived.